**Order of evaluation for `reach`**

`reach` in the Claude Enterprise Plugins API summarizes how far a plugin version extends on members' machines and beyond. Its values apply in sequence:

1. `remote`: the version declares an MCP server, a CLI, or something that counts as one, regardless of its other declarations.
2. `privileged`: not `remote`, but it meets a privileged condition (a hook, for example), or the server could not rule one out.
3. `contained`: neither of the above. Such a version typically has only skills, commands, and agents, with no file that meets a privileged condition.